Holding `system` and `tools` constant for a whole session and only ever appending to `messages` protects two things on the Claude API. The first is the prompt cache. The second is the model's prior thinking blocks, which are bound to their originating conversation on models that enforce this link and become invalid once that history is altered. The mechanism is called the preserved-thinking check, and the set of models it covers varies by release.